Three engineers, one principal and two staff, were brought together as a virtual team to start an internal project at Delivery Hero. The funding came from within the organization of Rodrigue Schäfer, the company's Vice President of Platform, who described the effort as self-funded. A Claude customer case study presents the project as an example of how Delivery Hero approaches intrapreneurship. What the team built was Herogen, the company's autonomous software delivery agent.